**Q: I hand-wrote a helper in the Anthropic Python SDK that takes the same parameters as a generated method. What will review ask me for?**

A test that keeps the two in sync. The repository-specific rules in the REVIEW.md file of anthropics/anthropic-sdk-python report as Important any hand-written method that repeats a generated method's parameters and has no `assert_signatures_in_sync` or `assert_overloads_in_sync` test.

The examples REVIEW.md gives of this pattern are `stream` and `parse`, which repeat the parameters of `create`. If your helper mirrors a generated method in the same way, include a test using one of those two assertions, since the finding applies when neither is present.